The organization tag is a label on an Azure Key Vault key used for Claude's customer-managed encryption keys (CMEK). It looks like this:

```text
anthropic-org-<ORGANIZATION_UUID>=true
```

Fill in your Anthropic organization ID in lowercase, leaving off the `org_` prefix. Copy the ID from the Organization settings page in the Claude Console, or from the **Organization and access** page under **Organization settings** in claude.ai. A key you already have needs the tag added first.